A code-migration service has one Claude model do the porting work while a second model is consulted for guidance. The developer upgrades the working model from Claude Fable 5.1 to Claude Fable 5.2, leaves the consulted model as it was, and starts getting 400 errors.

This arrangement is the advisor tool, in which the model doing the task is the executor and the model it consults is the advisor. When the executor is Claude Fable 5.2 (`claude-fable-5-2`) or Claude Mythos 5.2 (`claude-mythos-5-2`), only those same two models are accepted as the advisor. Naming any other advisor returns a 400 error.

The developer should upgrade both roles together. Since Claude Mythos 5.2 is available only to organizations verified through Anthropic's verification programs, a service without that verification pairs a Claude Fable 5.2 executor with a Claude Fable 5.2 advisor.